**Q: Don't I need to write a careful step-by-step prompt before Claude Code can fix a bug? That takes almost as long as fixing it myself.**

The Claude Code team's bug-fixing patterns are much shorter than that. With the Slack MCP enabled (an MCP server connects Claude Code to an existing tool), you can paste a bug thread into Claude and just say "fix", with no context switching. When the build is red, you can state the goal without micromanaging how:

```
go fix the failing CI tests
```

For distributed systems, point Claude at docker logs to troubleshoot. The team finds it surprisingly capable at this.